When a policy has a gap to close, the regulatory-legal plugin in Anthropic's Claude for Legal can draft a marked-up version of that policy. The redraft is only a proposal, and the policy owner reviews it; the command is `/regulatory-legal:policy-redraft`. Reviewing which comment periods on notices of proposed rulemaking (NPRMs) are open, along with their deadlines, is done through the plugin's tracker command, `/regulatory-legal:comments`.